Someone building a curriculum-design agent needs an announcement for its thorough mode. She wants deep work on real tasks, without dozens of helpers launched for a modest job or for "thanks, looks good."

The enter message in Anthropic's orchestration mode example for the Claude API addresses each concern. It asks for exhaustiveness and correctness over speed, sizes the fan-out to how the problem naturally divides, and exempts small turns. Workflow is the tool that runs subtasks as parallel agents. The Python text reads:

```python
MODE_ENTER = (
    "Orchestration mode is on: optimize for the most exhaustive, correct answer rather than "
    "the fastest one. Use the Workflow tool on every substantive task, sized to the problem's "
    "natural decomposition rather than the maximum the tool allows. See the Workflow tool's "
    "description for standing consent, granularity guidance, and quality patterns. Work solo "
    "only on conversational or trivial turns."
)
```

It is sent once as a mid-conversation system message, which the model and platform must support.